Before a Java program can configure itself from the environment for the Google managed version of Claude Models on Google Cloud, three inputs matter: Application Default Credentials, the variable `ANTHROPIC_VERTEX_PROJECT_ID` and the variable `CLOUD_ML_REGION`. The build also needs the matching add-on of the Anthropic Java SDK:

```kotlin
implementation("com.anthropic:anthropic-java:3.27.0")
implementation("com.anthropic:anthropic-java-vertex:3.27.0")
```

That add-on provides `VertexBackend`, whose `fromEnv()` method picks up those inputs.